**A newly deployed launcher setting isn't applied to Claude Code background agents**

Deploying `processWrapper`, the setting that puts a corporate launcher in front of Claude Code's background processes, doesn't change a supervisor that is already running. That process hosts background sessions, outlives your shell, and holds on to its original launch configuration. The setting takes effect when `claude agents` or `--bg` brings up a fresh supervisor. To make that happen, stop the current one after the rollout:

```bash
claude daemon stop --any
```